A site reliability engineer is reviewing a colleague's Claude Code settings and finds a shell allow rule that approves any command starting with the team's maintenance script. That script also accepts a flag that wipes data. She assumes the automatic safety check would catch the flag.

By default it might never see the command. Auto mode in Claude Code sends tool calls through a classifier that blocks destructive actions, but narrow Bash and PowerShell allow rules are resolved before that classifier runs, unless the command carries per-command allowed domains. A narrow rule can thus let through a destructive argument, such as a script path or flag that its prefix didn't anticipate.

To close the gap, she suspends the shell allow rules while auto mode is active:

```json
{
  "autoMode": {
    "classifyAllShell": true
  }
}
```

Commands that only an allow rule would have approved then take longer, since each waits for a classifier decision.